**Controlling whether Claude draws on earlier conversations**

A user may want Claude to stop searching old chats or stop using remembered context for now, then restore those abilities later. In the legacy memory experience, found in a few Team and Enterprise organizations, both features can be disabled and enabled again when needed, provided an owner has not switched memory off organization-wide. The place to do it is Settings > Your Claude (Settings > Capabilities for the older layout), which holds the toggles for past chat search and for memory.